Dmitri calculates the average cost per call for his support bot team, and his script broke the moment he asked for a split between tokens and web search: the call count came back empty. He is using the Claude API's Get Cost By Dimension endpoint, `GET /v1/organizations/analytics/cost`, a beta that needs `anthropic-beta: analytics-usage-cost-2026-08-24`.

In each row, `cost.requests` is the number of API requests in that row's scope. It is null whenever `group_by` includes `cost_type` or `token_type`, because the count has no per-component attribution. Dmitri should send a second request without those groupings and read `requests` from that ungrouped response.

One more case affects his average. For sandbox or code-execution events, `requests` counts execution spans rather than HTTP requests, and those rows appear with `product: null`. He should not treat those counts as calls made by his bot.